On a test call for her book club's custom video site, Amara watches a friend switch on a camera, yet nothing appears on her own screen. Her code joins the session and then simply waits. The video-sdk/web skill of the Zoom plugin explains that the Zoom Video SDK for Web is event-driven: an app must listen for events in order to render participant videos, and the skill marks this as critical.

It names three key events:

- `peer-video-state-change`
- `user-added`
- `user-removed`

Amara needs listeners for these three and has to render video in response to them, using `attachVideo()` rather than the deprecated `renderVideo()`. The skill's `examples/event-handling.md` guide covers the required events for video and audio.